**`/feedback` and trusted infrastructure for repeated auto mode blocks**

`/feedback` is the Claude Code command for reporting false positives from auto mode, the permission mode in which a classifier model reviews Claude's actions instead of you. It is one of two remedies for repeated blocks. The other is to have an administrator configure trusted infrastructure, adding trusted repos, buckets, and services through the `autoMode.environment` setting. Repeated blocks usually mean that the classifier is missing context about your infrastructure.